**When not to use orchestrator-workers**

The orchestrator-workers pattern from the Claude Cookbook, where a central LLM delegates subtasks to worker LLMs, is the wrong choice in three cases. For a simple task with a single output it brings unnecessary complexity. Where latency is critical, its multiple LLM calls add overhead. If the subtasks are predictable and can be defined ahead of time, simpler parallelization is the better option.